**Q: New to this. I have a recent iTerm2 and a Claude Code mod that should show an image, yet all I see is a gray description. What do I turn on?**

Switch to fullscreen rendering. In iTerm2, a mod's `Image` element draws as a picture only in that mode; otherwise Claude Code shows the element's dimmed `alt` text, which is the gray description you see. Run this at the Claude Code prompt:

```text
/tui fullscreen
```

Also check the environment variable `CLAUDE_CODE_ALT_SCREEN_FULL_REPAINT`. While it is set to `1`, the picture doesn't draw in iTerm2, so leave it unset. The version requirements apply too: iTerm2 3.5 or later, and Claude Code v2.1.305 or later.